**`code_execution`: the tool entry that accompanies Agent Skills**

`code_execution` is the name given to the code execution tool in the `tools` parameter of a Claude Messages API request. Agent Skills, which extend Claude with expertise such as building documents, require code execution, so any request that lists Skills in `container` has to include this entry as well. The entry has two fields, a versioned `type` and the `name`. In the Python SDK it is written like this:

```python
tools=[{"type": "code_execution_20260521", "name": "code_execution"}]
```

The version date appears in `type`, while `name` is the plain string `code_execution`.